Isolation is the real security control for the Claude API bash tool (`bash_20250124`). It means running the whole bash session inside a container or a virtual machine. The bash tool is a client tool: Claude names a shell command and your application executes it, so setting up that isolated environment is your application's work. A check that validates each command before it runs plays a smaller part. Such a check acts as a tripwire for obvious mistakes, and it is not an enforcement boundary.